**Worked Example: Time Off Through the isolved People Cloud Connector**

The isolved People Cloud connector, found in the Claude marketplace, lets employees reach their own isolved HR data inside Claude on a self-service basis. Its listing names four tools, which are the operations the connector exposes:

```
get_time_off_requests
get_time_off_summary
cancel_time_off_request
submit_time_off_request
```

All four names concern time off. The example below follows an employee who wants a few days away and matches each step to the tool whose name fits it.

1. **Signing in.** The connector authenticates via OAuth, an authorization standard. From then on it accesses only the data that the employee's role is authorized to see.
2. **Looking at the overall position.** The employee asks how their time off stands. The tool named for a summary is `get_time_off_summary`.
3. **Asking for the days.** The employee decides on dates and makes a request, which corresponds to `submit_time_off_request`.
4. **Reviewing requests.** Later the employee wants to see what they have asked for. The name that matches is `get_time_off_requests`.
5. **Changing plans.** The trip falls through and the employee withdraws the request, the job suggested by `cancel_time_off_request`.

One condition applies throughout. The listing says that capabilities vary based on the organization's isolved configuration and the services it has enabled, so what an employee can do through the connector at one organization may differ from what is possible at another.